**Giving a team access to a lab cluster from Claude Science**

Suppose an Enterprise organization with custom roles wants its analysts to reach a lab cluster. If they connect over SSH, opening **Add compute** takes **Computer access** and **Claude Code**, running Claude Science code takes **Local code execution**, and organizations that had the standalone app turned on must add **Connect to SSH hosts**. If the analysts use remote control instead, their role needs four permissions: **Computer access**, **Claude Code remote control**, **Claude Code cloud sessions**, and **Claude Code**.